The agent in a garden planning app jots down planting notes as files while it works. Its developer assumes she must copy those files out when each run ends and keep her own change history. With a Claude Managed Agents memory store (public beta), a text document collection that persists across sessions, the platform handles both jobs.

When the store is attached with `"read_write"` access, writes the agent makes under `/mnt/memory/<store-name>/` are persisted back to the store. They also produce memory versions, just like `memories.update` calls made from the developer's own host code. A memory version (`memver_...`) is an immutable snapshot recorded for each mutation, which gives an audit trail and point-in-time rollback. On self-hosted environments the directory is a synced local copy, so other sessions see the writes only after sync.